# Worked example: a Max subscriber moves from Claude Sonnet 4.6 to Claude Sonnet 5.5

Priya has a Max plan. Through autumn 2026 she used Claude Sonnet 4.6 for a long chat about a product launch, for a scheduled task, and for a Claude Code session. She returns to all three in late December 2026.

In Claude Desktop she opens the model selector, the control for choosing which model answers, and Sonnet 4.6 is gone. Checking Claude Mobile gives the same result. The model was removed from chat and Claude Cowork on the Free, Pro, Max, and Ultra plans as of December 8, 2026, and both apps were included.

Her launch chat is still in her account, because the removal deleted nothing. If she simply continues it, a Sonnet 4.6 chat moves to Claude Sonnet 5.5 or to her default model. Those are two possible outcomes, and not every chat switches automatically, so she follows Anthropic's recommendation and chooses Sonnet 5.5 herself.

The same exception covers tasks and scheduled tasks. Priya doesn't assume that her scheduled task has moved, and she chooses Sonnet 5.5 for it as well.

Claude Code comes last. Sonnet 4.6 left its model list on the Pro, Max, and Ultra plans on December 17, 2026, and a session started on that model may not have switched by itself. In her session she types:

```
/model
```

She picks Sonnet 5.5 from the menu that appears. Her chat, her scheduled task, and her coding session now all use Sonnet 5.5.